A research programmer, Rafael, keeps his lab's MCP server in Python. A colleague on a TypeScript project got Claude to load packaged analysis instructions with help from the SDK, and Rafael has spent an hour searching the Python package for the equivalent shortcut.

He won't find one. The feature is Skills over MCP, which lets an MCP server give Claude skills through the MCP Skills extension, and the MCP Python SDK (`mcp` 2.3.0) has no skills helper. The automatic support belongs to the TypeScript SDK (`@modelcontextprotocol/server` 2.5.0).

In Python, Rafael adds the methods himself with the SDK's `Extension` class. His server must answer `skills/list`, `skills/get`, and `resources/read`, with `resultType: "complete"`, an integer `ttlMs`, and `cacheScope` in each result. It also serves MCP revision 2026-07-28 and declares `io.modelcontextprotocol/skills` in its `server/discover` response.